# Decision guide: which Claude Code 2.1.345 command fits the situation

**You need to sign in through your organization's cloud identity.**
Use `/login` if your organization is managed in Anthropic's Enterprise Admin Console. Version 2.1.345 added two options there, which replace gcloud or az:
- On Vertex AI, sign in with Workforce Identity.
- On Foundry, sign in with Microsoft Entra ID.

Workforce Identity has a precondition. An admin must register the redirect address ending in `/gateway-sign-in/callback` with the identity provider before people update, or they can't sign in.

**You need an older model on Bedrock or Vertex.**
Open `/model`. When a version is pinned with a setting such as `ANTHROPIC_DEFAULT_OPUS_MODEL`, the list now includes versions older than the pinned one as well. If you want a different list, define it with `modelPicker`.

**You see a new warning on Bedrock or Vertex.**
Check two things. Your region settings may not fit your model, or only some of your model settings may have `[1m]`. Claude Code 2.1.345 warns about both.

**A workflow failed, or you stopped it.**
Go to `/workflows` and press `p` to resume it. Agents that had finished don't run a second time.

**You want to select text in fullscreen mode.**
No command is needed, and neither is dragging. Click where the selection starts, then Shift-click where it ends. This depends on the terminal, since it works only in those that pass Shift-clicks to Claude Code.